**We have connectors configured in Claude for Government. Is there anything to check on them before rolling out the Excel, Word, and PowerPoint add-in?**

Yes. The Claude for Microsoft 365 pane, in early access in Claude for Government, connects from each device directly to every connector that applies to Claude for Microsoft 365; see the **Connectors** card for those. Because the connection comes from the user's device, each of these connectors must be reachable from users' networks. Each one must also accept cross-origin requests from your Claude for Government host, which is the origin the add-in runs from. Go through the applicable connectors and confirm both conditions before you deploy the manifest.